A contractor writing a TRES Finance query wants to look up several balances by their identifiers. He is unsure how to declare the list, and he also needs to know how blockchains are spelled in requests.

The schema notes in the `tres-recon-gaps` skill, part of the TRES Finance plugin for Claude Code, cover both points. According to the skill, the `id_In` argument of the `assetBalance` query takes `[String]`, not `[ID]`, so the variable is declared as a list of strings:

```graphql
query GetAssetBalancesWithFiat($ids: [String], $limit: Int, $currency: String) {
  assetBalance(id_In: $ids, limit: $limit, currency: $currency, excludeUnderDelegation: true) {
    totalCount
    results {
      id
      historicalBalance
      reconciliation
    }
  }
}
```

Blockchains are named by the Platform enum, the type that the `createPlug` mutation requires for its `platform` argument. The skill lists `ETHEREUM`, `BASE`, `ARBITRUM`, `OPTIMISM`, `POLYGON`, `AVAX`, `AVALANCHE_P_CHAIN` and `MANTRA` as values. That list is partial, and other values exist.